Reading traffic logs, a QA engineer named Sofie notices that one tool invocation shows up as two `tools/call` messages with different ids. She suspects a duplicate-send bug in the Model Context Protocol (MCP) client she is testing.

If the server asked for the client's directories in between, this is the normal flow of MCP Roots in protocol version `2026-07-28`. Roots are the filesystem locations a client marks as relevant. The exchange has three steps:

1. The client sends `tools/call` with id 1.
2. The server replies with an `InputRequiredResult` containing `roots/list`.
3. The client sends `tools/call` again with id 2, carrying `inputResponses` with the roots plus the `requestState`.

Sofie should verify that the second call has a new id and includes both items. Roots is deprecated as of `2026-07-28`, and new implementations SHOULD NOT adopt it.